A request running on `claude-haiku-5-5` can have Claude retrieve a URL's full content, and so can one on `claude-sonnet-5`, `claude-sonnet-5-5` or `claude-sonnet-5-6`. The same is true of `claude-opus-5`, `claude-opus-5-5` and `claude-opus-5-6`, of `claude-mythos-5`, `claude-mythos-5-1` and `claude-mythos-5-2`, and of `claude-fable-5`, `claude-fable-5-1` and `claude-fable-5-2`. Together with `claude-mythos-preview`, these 5-series models are on the supported list for Claude Platform's web fetch tool, which reads webpages and PDF documents.